A drinks brand's creative reviewer has a guideline that nobody in an ad may look under 25. Her engineer says no field holds that fact and no comparison can express it.

The Claude Cookbook guide "Content policy enforcement with Claude" handles such clauses with an LLM assertion. When Claude compiles the policy and a clause can't reduce to comparisons over extractable facts, the compiler creates a new field under `derived_fields`. The entry has a `type` of boolean or null, a `judge` instruction phrased as a precise yes/no question, and a `source_policy` naming the clause:

```json
"derived_fields": {
  "depicted_person_apparent_under_25": {
    "type": ["boolean", "null"],
    "judge": "True if any person depicted appears to be under 25. Null if no people or indeterminate.",
    "source_policy": "1.1"
  }
}
```

Rules then reference it like any other field, as `{"field": "depicted_person_apparent_under_25", "op": "eq", "value": true}`. The guide's policy is fictional.